**The quality bar in a latency hill-climb**

The quality bar is the level of eval quality that a faster configuration of a Claude-powered app must still reach. In an eval hill-climb (repeated change-and-rerun rounds on a fixed eval) aimed at latency, the bar is the one the user set for the latency work. It replaces the loop's usual standard of "within noise of baseline", and the two are the same only when the user gave no bar. The tasks that the latency work set aside, and its final re-run, apply as well.